When the current branch has an open pull request or merge request, Claude Code can display a badge for it in the prompt footer, and the color of the badge's underline reflects its status. The feature is enabled by default. Its row in the `/config` menu reads **Show PR status footer**, and the underlying setting is the Boolean global config key `prStatusFooterEnabled`, kept in `~/.claude.json`.